A team behind a CRM assistant has registered a new OAuth application with its vendor, so the client ID has changed while the MCP server address stays the same. They look for a way to edit the stored login in place and find that the client ID is fixed.

In Claude Managed Agents, credentials sit in a vault, the credential store attached to sessions. Four fields on a credential are immutable: `mcp_server_url`, `secret_name`, `token_endpoint`, and `client_id`. Changing any of them takes two steps:

1. Archive the existing credential.
2. Create a new credential with the new value.

The order matters here. `mcp_server_url` must be unique among a vault's active credentials, so creating the replacement first returns a 409. Archiving frees that key for the replacement. It also purges the old secret, so the team needs the secret values ready to supply for the new credential.